**Q: I've been treating the weekly policy-monitor run as our watch on new privacy laws. If a regulation changes, it flags that, right?**

It doesn't. The `policy-monitor` skill in the privacy-legal plugin of Anthropic's claude-for-legal repository monitors internal practice drift, which is the gap that opens when a team's own practice moves forward and its privacy policy stays behind. A privacy impact assessment that approves a data category the policy never mentions is that kind of drift. External legal changes fall outside what it monitors. Catching regulatory changes belongs to a separate skill, `reg-gap-analysis`, so that is the one to use when the law itself has changed.